**Our whole office uses Claude Code, and web fetches keep dying with a rate-limited safety check. Is there anything we can do other than wait?**

You can turn the check off in Claude Code's settings. Before fetching a page, the WebFetch tool sends the hostname to `api.anthropic.com` to check it against Anthropic's domain safety blocklist. The endpoint answers with HTTP `429` when too many domain checks come from one network, and that shared limit can stay exhausted for minutes. If sessions on your network hit this often, set `skipWebFetchPreflight: true` in settings:

```json
{
  "skipWebFetchPreflight": true
}
```

Keep in mind what the setting does: it skips the domain safety check itself, which is the comparison against the blocklist.